**We're Defense Access only, so I believe the Cyber Defender Program pen test doesn't apply. Right?**

It does apply if you operate under a data retention exemption. The Anthropic Cyber Defender Program Requirements (version 1.0, effective November 16, 2026) require penetration testing for Offensive Constrained Offerings (Red Team or Specialized Access) and for Defensive Constrained Offerings (Defense Access) with that exemption.

The tester must be a qualified independent third party or an internal red team independent of the team building the offering. Anthropic provides the scope, which expressly includes attempts to obtain unconstrained model access. Remediate all High and Critical vulnerabilities before general availability of the offering or of any material change to it. Before general availability, give Anthropic the executive summary, all in-scope findings and evidence of remediation.